**`nc -z -w 3` output for blocked addresses and for broken tests**

`nc -z -w 3 <address> <port>` tries a connection from the `worker` container of a self-hosted Claude Managed Agents sandbox on Kubernetes, to imitate the check that a sandbox makes when it starts:

```bash
kubectl -n cma exec <pod-name> -c worker -- nc -z -w 3 <address> <port> && echo reachable
```

For an address that is blocked, all that `kubectl` reports is the exit code. A message that complains about the pod, or about `nc` itself, has a different meaning: the test never ran, so it shows nothing about whether the address is blocked.